Seeing actual results against both the budget and the forecast in one view calls for seven figures per metric: the budget, the forecast, the actual, the budget variance in dollars and in percent, and the forecast variance in dollars and in percent. Rows cover line items like Revenue, COGS and Gross Profit. That layout is the Three-Way Comparison Framework provided by the variance-analysis skill, which belongs to the finance plugin in Anthropic's knowledge-work-plugins repository.